**A conversation at the whiteboard: tool output or system context?**

Two engineers were extending a shipping assistant built on Claude Managed Agents, a beta API that uses the header `managed-agents-2026-04-01`.

"Our custom tool looks up delivery dates," said Priya. "I also want the agent to write dates as day, month, year from now on. Can I put that instruction in the tool's reply?"

Tomás separated the two jobs. The reply to a tool call is a `user.custom_tool_result` event. Its `custom_tool_use_id` says which call is being answered, its `content` array holds the output blocks, and `is_error` is a boolean. He wrote one out inside the SendEvents body, an object whose `events` array lists typed events:

```json
{
  "events": [
    {
      "type": "user.custom_tool_result",
      "custom_tool_use_id": "sevt_abc123",
      "content": [{ "type": "text", "text": "Arrives Friday" }],
      "is_error": false
    }
  ]
}
```

"A standing instruction is system-level context," he went on. "Send it in that same envelope with `type: "system.message"`. It gets appended, and it holds for this turn and later ones."

Priya asked whether any model would take it. Tomás said that only the agent's primary model is checked, and he asked which one they ran.

"Claude Sonnet 5."

"That one is not supported. Claude Sonnet 5.5 and later are. So are Claude Opus 4.8 and later, Claude Haiku 5.5, and Claude Fable and Claude Mythos in versions 5, 5.1 and 5.2."

They returned the tool result as written and scheduled a move to Claude Sonnet 5.5 before adding the date instruction.